**Q: Events in my Zoom Meeting SDK web app behave unpredictably, and I suspect it's how I wire up listeners. Am I on the right track?**

You are, according to the Zoom plugin in Anthropic's knowledge-work-plugins repository. The fast decision tree in its Meeting SDK Web Client View 5-Minute Preflight Runbook links random event behavior to two listener mistakes: listeners that were attached multiple times, or listeners that were detached too early. Check both where your code registers them and where it removes them. The same runbook places handler registration at SDK initialization and the removal of listeners and subscriptions at component or app teardown.